A logistics analyst named Tunde can explain out loud how orders move from the web shop to the warehouse to the courier, but he has never been good at drawing boxes and arrows. His manager wants a picture of the flow and a written explanation of it.

The Eraser listing in the Claude marketplace describes three kinds of work that fit his problem. According to the listing, a user can "describe a system in natural language and have your agent generate a complete diagram". It also says that a user can create rich technical docs from code or conversations, and manage files across their Eraser workspace.

So Tunde describes the order flow in ordinary sentences and asks for a diagram. He then asks for a technical document based on the same conversation, and he handles the resulting files in his workspace from Claude.